Who signs an agent's token when you run Claude Managed Agents on your own server? Your server does, because a self-hosted Claude Managed Agents server acts as its own token issuer, and you have it sign a token per agent. This arrangement replaces a hosted-service feature that self-hosted servers don't have: Anthropic-signed workload authorization grants.